An engineer at an online furniture store is rolling back self-hosted Claude Managed Agents on Kubernetes. He scales the servers to zero so that he can put a restored database in place, and soon the pods are running again. His cluster uses Argo CD, which keeps deployments matched to a source definition.

Automated sync explains the symptom. When a tool such as Argo CD manages a self-hosted Claude Managed Agents deployment, it can undo manual changes and restart whatever you stop. Turn its automated sync off before the database swap, the step where the restored database takes over the current database's name.

Two conditions must both hold before sync goes back on: everything is running again, and the tool's source matches what you deployed. Stopped components have to stay stopped during the swap, or sessions created since the backup can lose their files before you copy them.